**The deprecated `org:billing_attribution` scope in Linked billing**

Linked billing is a beta feature of Claude Platform OAuth on the Claude API. It lets your customers pay for the Claude usage in your product through their own Claude organization. You register your product as an OAuth app in the Claude Console, and each customer approves that app for one or more scopes.

Some apps carry an older scope. `org:billing_attribution` is deprecated, but an app that was created before `billing:attribution` existed can still have it.

A customer whose approval covered only `org:billing_attribution` receives no token of their own. That leaves one way to bill them: your back end authenticates as the app's operator service account, the service account selected on the app's **Client authentication** tab.

The response to the code exchange can be misleading here. It does contain an `access_token` for such a customer, yet that value isn't a customer's own access token, and you shouldn't use it as one.

Two events end billing for a customer in this position. The first is the end of the customer's connection to your app. The second is your turning off operator-only authentication. With that setting off, only customers' own access tokens can bill, and a customer on the deprecated scope alone doesn't have one.

Both points matter when you take over an older app. Check whether any customers approved only `org:billing_attribution`, because their billing depends on the operator service account and on operator-only authentication staying on.